Setting `"eager_input_streaming": True` on a user-defined Claude API tool causes large inputs for that tool to stream while they are being generated. The key sits at the top level of the tool definition, next to `name`, `description` and `input_schema`. A Python manual tool loop built on `client.messages.stream(...)` sets it on each user-defined tool. The cost is that the server stops validating the input, which leaves the application responsible for checking it before the tool runs.

```python
tools = [
    {
        "name": "write_file",
        "description": "Write text to a file at the given path",
        "eager_input_streaming": True,
        "input_schema": {
            "type": "object",
            "properties": {
                "path": {"type": "string"},
                "contents": {"type": "string"},
            },
            "required": ["path", "contents"],
        },
    }
]
```